A restaurant chain's inventory agents run on a server that passes a store code from each session's metadata on to the ordering service in a request header. A shift manager tries to set the store code himself and receives `403`.

His role explains it. On a self-hosted Claude Managed Agents server with single sign-on, `developer` and `user` have the same access to agents, skills, sessions, vaults, memory stores, and environments. They differ when the server forwards session metadata to other services in request headers or agent tokens. A `developer` may set the forwarded keys to any value, while a `user` who sets one gets a `403` error.

Upgrading the manager isn't automatically right. The ordering service might rely on the store code, and as a `developer` he could enter any store's code. The chain should give `developer` only to people it trusts to choose those values and `user` to everyone else.